Marcus manages tooling for a university research group and keeps a spreadsheet of which new Anthropic features apply to which kind of account. A graduate student mentions a way to check an agent's settings against a security guide, and Marcus needs to know which column it belongs in.

The feature is the Claude Code command `/claude-api managed-agents-secure`, which compares a Claude Managed Agents agent's settings with Anthropic's published security guide before the agent goes to production. Anthropic's changelog entry for it, titled "Check a Claude Managed Agents agent against our security guide with one command," has an account type field, and the value there is API. Marcus files the security check under API in his spreadsheet.